**Q: One of our staff is switching from a Windows laptop to a Mac. We have export and import turned on in Claude for Government, so can she carry her Claude Desktop data across?**

Not with this feature. **Export and import between computers** requires both computers to have the same operating system, so a move from Windows to macOS doesn't meet the requirement. There is a second condition as well: both the old and the new computer need an up-to-date Claude Desktop. For moves that meet both conditions, the member exports a zip file on the old computer and imports it on the new one. That file is not encrypted.